**Q: What actually makes "Contextual BM25" contextual at query time? Isn't it ordinary keyword search on the chunk text?**

The difference is that the query covers two fields. `ElasticsearchBM25.search`, in the Python code of the Claude Cookbook guide "Enhancing RAG with contextual retrieval" (September 13, 2024), runs an Elasticsearch `multi_match` query over `content` (the raw chunk) and `contextualized_content` (the context generated for it). A keyword can match in either one.

```python
def search(self, query: str, k: int = 20) -> list[dict[str, Any]]:
    self.es_client.indices.refresh(index=self.index_name)
    response = self.es_client.search(
        index=self.index_name,
        query={
            "multi_match": {
                "query": query,
                "fields": ["content", "contextualized_content"],
            }
        },
        size=k,
    )
```

The method refreshes the index before querying, and `k` defaults to 20. Every hit comes back as a dict with `doc_id`, `original_index`, `content`, `contextualized_content` and `score`.